# How Zoom RTMS Examples Are Structured for AI Services

The partner-built Zoom plugin in the GitHub repository anthropics/knowledge-work-plugins contains an RTMS skill, and that skill's `ai-integration.md` example file shows how to connect Zoom RTMS to AI services for transcription, analysis and meeting assistants. RTMS is used through the `@zoom/rtms` SDK, which hands audio and transcript data to callbacks. The examples work with meetings, webinars and Video SDK sessions.

All of the examples follow one skeleton:

```javascript
import rtms from "@zoom/rtms";

const RTMS_EVENTS = ["meeting.rtms_started", "webinar.rtms_started", "session.rtms_started"];

rtms.onWebhookEvent(({ event, payload }) => {
  if (!RTMS_EVENTS.includes(event)) return;

  const client = new rtms.Client();
  // set parameters and register data callbacks

  client.join(payload);
});
```

A single webhook handler serves all three product types. The `RTMS_EVENTS` array lists one start event for each, and the handler returns immediately for any event outside that list. When a start event arrives, the handler builds a client, sets its parameters and callbacks, and calls `client.join(payload)` as the last step.

Three client callbacks recur across the examples:

- `client.onAudioData((buffer, timestamp, metadata) => ...)` receives audio buffers. The transcription examples pass these to a speech-to-text service.
- `client.onTranscriptData((buffer, timestamp, metadata) => ...)` receives transcript data, which the summarization example stores.
- `client.onLeave(...)` holds cleanup code, for instance closing a transcription connection or clearing a timer.

The two data callbacks take the same three arguments. What changes from one example to the next is the service that receives the buffer and the cleanup that runs on leaving.